**App updates on Linux**

App updates for Claude Desktop on 3P on Linux follow your package manager's own proxy configuration. That is the setting that applies to the update check and download on this platform. It differs from macOS and Windows, where updates involve both the OS proxy settings and the app proxy (the proxy pinned with `egressProxyUrl` or `egressProxyPacUrl` if set, otherwise the OS one).